# Troubleshooting: PDFs and file reads in Claude Code

**Symptom: a PDF or request fails with a size error.**
Read the message itself first. Claude Code 2.1.31 (February 4, 2026) improved the PDF and request size errors so that they stated the actual limits, which were 100 pages and 20MB. Compare your file against both numbers.

**Symptom: an `@` mention of a PDF did not put its contents in the conversation.**
This matches a change in 2.1.30 (February 3, 2026). From that release, a PDF of more than 10 pages returned a lightweight reference when `@` mentioned and was not inlined into context. The same release gave the Read tool, which is Claude Code's dedicated tool for reading files, a `pages` parameter for specific page ranges:

```
pages: "1-5"
```

Ask for the range you need so that the Read tool can fetch those pages.

**Symptom: you expected `cat` or `grep` commands and saw tool calls.**
Two releases moved Claude Code in that direction on purpose. Version 2.1.21 (January 28, 2026) improved it to prefer the file operation tools Read, Edit and Write over cat, sed and awk. Version 2.1.31 then revised the system prompts to point more clearly toward Read, Edit, Glob and Grep in place of `cat`, `sed`, `grep` and `find`, which reduced unnecessary bash commands.

**Symptom: none of these explains the problem.**
Run `/debug`, which 2.1.30 added so that Claude could help troubleshoot the current session. That release also changed `/model` to execute immediately, where it had previously been queued.